**Q: Our Meta results keep sliding while frequency goes up. Am I right that the PaidSync plugin's fatigue skill begins with Meta's own signals?**

You are. The `creative-fatigue-scan` skill in the PaidSync plugin for Claude reads Meta's own fatigue flag and rankings first. Your situation is one of the cases it is written for: why Meta results slide as frequency climbs. PaidSync also lists it for asking which Meta ads are tired, for questions about creative fatigue in general, and for deciding what creative to brief next.